# Timeline: a permission request that ends in an interrupt

This sequence traces a Claude Managed Agents multiagent session (beta header `managed-agents-2026-04-01`) with no workflow runs. A primary agent has delegated a database cleanup to a subagent, which works in its own session thread.

**1. The work begins.** The client watches the primary thread, meaning the session-level stream at `/v1/sessions/{session_id}/events/stream`. This view is condensed, so it shows the subagent starting but not its full activity. Those details belong to the subagent's session thread.

**2. The subagent blocks.** It needs permission to run a tool. Blocking events do surface on the primary thread, so the client sees the request while the child waits on `requires_action`.

**3. The operator stops that thread.** With the Python SDK, where `thread` is the child:

```python
client.beta.sessions.events.send(
    session.id,
    events=[{"type": "user.interrupt", "session_thread_id": thread.id}],
)
```

The first argument identifies the session; the event itself names the thread.

**4. The pending call closes.** Its error tool result reads "Tool execution was interrupted before completion. Please retry." The platform then re-emits `session.thread_status_idle` with `stop_reason: end_turn`. No model sampling takes place in this step.

**5. The primary agent hears nothing.** A child normally reports to the primary thread's agent when its turn ends, but an interrupted child sends no such report. The primary agent, still waiting on this child, begins no new turn.

**6. Something wakes it.** Either another thread's report arrives, or the client sends a `user.message`. If the cleanup subagent was the only other thread, no report is coming, and the operator's message restarts the primary agent.